A genealogy website has a feature that condenses old obituaries into family-tree notes. It was wired up to three models over the years: Claude 2.0 for short notices, Claude 2.1 for longer ones, and Claude Sonnet 3 for translations. All three paths now fail, and the maintainer wonders whether an outage is to blame.

The cause is model retirement on Claude Platform. Anthropic retired Claude 2.0, Claude 2.1, and Claude Sonnet 3 on July 21, 2025. From that date on, every request naming one of those three models returned an error, so sending the same call again does not help. The maintainer needs to find each place where the code names Claude 2.0, Claude 2.1, or Claude Sonnet 3 and replace it with a model that has not been retired. Anthropic's Model deprecations page covers these retirements in more detail.